**Who each plugin rollout route reaches**

Organization settings on claude.ai deliver a Team or Enterprise organization's plugin to members on their claude.ai account. Members then have it in chat, in Cowork, and in Claude Code sessions that sync from that account. Claude Code managed settings deliver the plugin differently: it reaches Claude Code on every machine that receives the settings. The first route follows the member's account, and the second follows the machine.